Ruben inherited an agent that prepares monthly sales reports. He needs to know whether it can kick off planned jobs by itself and which agents such a job may draw on. Claude Managed Agents shows this in the `workflows` member of a `multiagent` configuration with `type: "multiagent_20261001"`, part of the agent object returned by the beta endpoint `POST /v1/agents` (header `anthropic-beta: managed-agents-2026-04-01`).

If `workflows` is `{"type": "disabled"}`, the agent cannot start workflow runs. If it is enabled, `inline_agents` tells him whether a run's plan can define inline agents, which are not saved. The `predefined_agents` array lists the saved agents that a run's plan can use, each resolved to a specific version:

```json
"workflows": {
  "type": "enabled",
  "inline_agents": {"type": "enabled"},
  "predefined_agents": [{"type": "agent", "id": "<agent id>", "version": 1}]
}
```